**Worked Example: Planning a Custom UI Meeting App on Windows**

A developer new to the Zoom Windows Meeting SDK wants a C++ desktop app with a Custom UI that also captures video. The `zoom-meeting-sdk-windows` skill in the partner-built Zoom plugin (anthropics/knowledge-work-plugins) supplies a reading plan.

The developer first follows the skill's seven-step order for newcomers: architecture pattern, build errors, JWT authentication, callback fixes through the Windows message loop, required virtual methods, video capture, and troubleshooting. Video capture is optional in that order, but this app needs it.

For the design, the developer turns to the concept documents. `custom-ui-vs-raw-data.md` guides the choice between SDK-rendered and self-rendered Custom UI. `custom-ui-architecture.md` explains child HWNDs (window handles), D3D, layout and events. `singleton-hierarchy.md` helps in navigating the SDK's 4-level deep service tree.

At step five, `references/interface-methods.md` lists the required virtual methods: 13 for Custom UI, in addition to 6 for Auth and 9 for Meeting. It also shows how to avoid abstract class errors.

Working code comes from the examples. `custom-ui-video-rendering.md` shows an active speaker plus gallery layout, and `raw-video-capture.md` covers YUV420 capture, recording versus streaming, and permissions. Raw YUV files have no headers, so playback needs the format stated explicitly:

```cmd
ffplay -video_size 1280x720 -pixel_format yuv420p -f rawvideo output.yuv
```

Should the app grow, other examples cover capturing screen share as YUV420 frames, sending custom video, audio or share through a virtual camera, mic or share, and recording MP4 locally with a permission flow and encoder monitoring.